**Claude Code v2.1.214 and the shell-config hang**

Claude Code v2.1.214 or later resolves the hang that `claude update` and `claude doctor` showed when a directory occupied a shell configuration path such as `~/.zshrc` or `~/.bashrc`. You can't reach the newer version through `claude update`, since that command is one of the two that hang on affected versions. Rerun the install script instead; on macOS or Linux:

```bash
curl -fsSL https://claude.ai/install.sh | bash
```

The alternative fix, with no upgrade, is to move the offending directory aside.